Before launch day, a developer at an architecture practice wants to know that his new prompt filter won't reject everything colleagues send to Claude, and roughly how fast it answers.

Inference hooks for Claude Enterprise include **Test connection** in the endpoint dialog box. It sends a synthetic prompt to the AI security server, the service that returns verdicts. A successful result states whether the answer was allow or deny, which reveals a deny-everything default before enforcement starts. It also gives the round-trip time Anthropic measured for that single request, made on a new connection with the handshake counted.

One detail trips people up. The test uses the URL and headers as they stand in the form, not the saved values. If he stored authentication headers earlier, he has to type their values in again before running it.